# How a custom tool call splits a Messages trace into two requests

A request for a custom tool such as `get_weather` ends the current Messages API request. The Anthropic SDK's tool runner, a helper that executes your tools and returns results to Claude, runs the tool and sends a second request. In an OpenTelemetry trace, each request is an SDK client span wrapping a same-named Claude API server span, and the parent of the sequence is `anthropic.messages.tool_runner`:

```text
anthropic.messages.tool_runner
  anthropic.messages.create (CLIENT)
    anthropic.messages.create (SERVER)
  anthropic.custom_tool_use get_weather
  anthropic.messages.create (CLIENT)
    anthropic.messages.create (SERVER)
```